**Q: I use both Claude and Claude Code. Has Anthropic said anything about how finding extensions will work across the two?**

It has. On September 25, 2026, Anthropic said that one discovery experience would roll out across Claude and Claude Code over the coming weeks. That was a forward-looking statement about a rollout, and Anthropic gave the timing as "the coming weeks" without naming a date.

The statement appeared in the article "Build plugins for Claude," which introduced the directory submission portal for the Claude directory and called plugins the main way for third-party developers to create extensions for Claude.